**Q: My project depends on the Agent SDK. I always let Claude run `npm ci` inside the Claude Code sandbox. Can I keep doing that?**

Not on macOS or Linux, as of Claude Code 2.1.346. That release, dated December 11, 2026, changed the sandbox on those two platforms to keep Claude Code's own program read-only. If your project installs Claude Code or the Agent SDK as a package, run the install outside the sandbox:

```
npm ci
```

The same applies when you update that package: do it outside the sandbox. The advice is aimed at projects that install Claude Code or the Agent SDK, and yours is one of them.